**The `page` cursor when listing Claude Enterprise spend limit increase requests**

The `page` parameter of `GET /v1/organizations/spend_limit_increase_requests` takes the opaque `next_page` cursor from an earlier response. The cursor must match the current `status[]` and `actor_ids[]` filters, or the call returns 400 "page cursor does not match current query parameters". A cursor from another API version returns 400 "page cursor was issued by a different API version; restart pagination". The endpoint is part of the Claude Enterprise Admin API, in public beta for Enterprise organizations with usage credits enabled.